**A fresh commit that the running agent ignores**

Midway through a long refactoring session, Hiro pushes a new database migration procedure to his repository and asks the agent to use it. The agent's list of procedures has not changed.

This is the expected lifecycle of repository skills in Claude Managed Agents (beta `managed-agents-2026-04-01`, Anthropic-hosted `anthropic_cloud` environments only). Repository skills are folders at `.claude/skills/<name>/SKILL.md` in a mounted GitHub repository. Discovery runs once, when the session starts, and the result is persisted for that session. Pushing a new skill mid-session does nothing for the session already running.

The next session created against the repository sees the new skill. Hiro calls `client.beta.sessions.create` again in the Anthropic Python SDK with the same `github_repository` resource. He checks that its `checkout` points at the branch he pushed to, because discovery follows the checked-out ref.